**Checking when a Claude model can be retired**

Planning a migration, such as a move from the legacy Claude Opus 5.5 to the current Claude Opus 5.6, involves knowing where a model stands in its lifecycle and what retirement commitment applies to it. One Claude Platform page gathers that status and those commitments for all Claude models. Its title is "Model deprecations", and the address is https://platform.claude.com/docs/en/about-claude/model-deprecations.